**Q: The New project dialog in Claude Code asks "What do you want to work on?" Should I put my coding rules there, and can I skip it?**

You can skip it, and it isn't the place for rules. In Claude Code Projects (public beta), **What do you want to work on?** is an optional single line that becomes the project's goal, which Claude works toward in the project conversation. An example is "Hold p95 API latency under 200 ms". If you leave it empty, you can add a goal later in **Project settings > Memory**. Standing rules for how threads (the worker sessions) should operate belong in project instructions, which you set once the project exists. The **Name** field controls how the project appears in the **Projects** list.